Someone who wants a child's iPhone, or a parent's iPhone, to hold nothing but a chosen set of apps has an option in the Claude marketplace. The plugin that claims to do this, in the words of its own listing, "keeps only the apps you choose," and its name is Tinyphone. A Mac is part of the arrangement, since Tinyphone for Mac on macOS 27 is required.